Spellbook is a legal AI company whose Claude-powered agents draft and review contracts inside Microsoft Word and compare their terms against the market. By the time a lawyer opens a contract, the AI has often already pulled it in from email, Slack, or Salesforce, flagged the risks, and drafted the redlines (the proposed edits to the text). Anthropic's case study reports that Spellbook, which launched in 2022, has grown to 5,000 customers across 80 countries. They range from law firms to in-house legal teams at companies like LG, Dropbox, and eBay.